The contents of a file and the history of a git repository are both data that can serve as context for a language model. When a Model Context Protocol (MCP) server offers such data, and the client attaches and manages it, the application is in control. The 2026-07-28 MCP specification uses file contents and git history as its examples of the primitive called Resources.